**Enterprise Search: the problem and the design behind it**

Enterprise Search is one of the plugins that Anthropic publishes in its anthropics/knowledge-work-plugins repository on GitHub. It is designed primarily for Cowork, Anthropic's agentic desktop application, and it also works in Claude Code. Its README closes with a short statement of philosophy that has two parts: a diagnosis and a response.

The diagnosis concerns scattered information. According to the README, knowledge workers spend hours every week hunting for things spread across their tools. The answer usually does exist somewhere, perhaps in a Slack thread, an email chain, a doc or a wiki page. Getting to it, however, means searching each tool individually, cross-referencing the results, and hoping that the right place was checked.

The response is to stop treating those tools as separate places. The plugin regards all of a company's tools as one searchable knowledge base, an idea the README condenses into "One query, all sources, synthesized results." Anthropic's text argues that a company's knowledge shouldn't be locked in silos and that a user should be able to search everything at once.

The plugin's described mechanism follows from that stance. A question is decomposed, targeted searches run across every connected source at the same time, and the results are synthesized into a single answer with source attribution. A source here is a connected tool, such as chat, email, cloud storage, a wiki, project management, a CRM or a ticketing system, and each one is an MCP connection added in the user's MCP settings. The README notes that answers become more complete as more sources are connected.